**Free courses for learning Claude Code**

Someone who has installed Claude Code and wants to learn it through a course can do so at no cost and at their own pace. "Claude Code in Action" and "Claude Code 101" are two of the courses available on those terms. Both are offered by Claude Academy, which is found at academy.claude.com.